To be helpful, a developer at an analytics startup pastes a large preview of a spreadsheet's rows into the same tool result that offers the spreadsheet for download. With big exports, Claude starts refusing the response.

His MCP server is a Claude connector from the Connectors Directory that uses the experimental File Uploads and Downloads extension (`io.modelcontextprotocol/files`). A size limit covers three kinds of response: one that finishes an upload, one that asks Claude to send a file, and one that returns a file. Each must stay under 1,000,000 bytes, with room to spare, or Claude can refuse it.

The file itself is not the problem. Bytes at a target, the address where a file is sent or fetched, don't count toward the limit. He drops the preview, describes the file briefly in `content`, and leaves the data at the target:

```json
"content": [{ "type": "text", "text": "Offering q3-orders.csv for download." }]
```